**Our agent chains many tool calls on Claude Opus 4.6, and we're moving it to Claude Opus 5.6. Can I give the model a token allowance that covers the entire loop?**

Yes, that feature is called a task budget. It tells Claude Opus 5.6 how many tokens it has for a full agentic loop. Task budgets are in beta, and your Messages API request needs this beta header:

```text
task-budgets-2026-03-13
```

Trying task budgets is a recommended change for applications that migrate to Claude Opus 5.6 from Claude Opus 4.1, Claude Opus 4.5, Claude Opus 4.6, Claude Opus 4.7, or Claude Opus 4.8, so your starting model is among them.